**Briefing: the Acme Insurance sample manual in claude-cookbooks**

Anthropic's claude-cookbooks repository on GitHub includes a file at `cost_optimization/assets/policy_manual.md`. The file is sample data. It is written as an internal "Auto Claims Adjudication Manual" for Acme Insurance, an insurer that is made up, and its rules should be read as that company's invented procedures.

*What Sections 6 to 8 hold.* Section 6 gives an authority and approval matrix for claims roles, from Adjuster I up to the Large Loss Committee, along with escalation and reserve rules. Section 7 is a set of customer letter templates with bracketed placeholders such as [CLAIM #] and [AMOUNT]. Section 8 covers regulatory and timeline requirements.

*The general standard for handling claims.* Section 8.1 says that all handling must comply with the NAIC Unfair Claims Settlement Practices Model Act as adopted in each state. In the manual's summary, the core obligations are five:

1. Acknowledge claims promptly.
2. Investigate promptly and fairly.
3. Affirm or deny coverage within a reasonable time.
4. Offer fair settlement when liability is reasonably clear.
5. Give a written explanation for any denial, citing specific policy language.

*The letter for an open coverage question.* One Section 7 template, ROR-01, is a reservation of rights letter. It tells the insured that the insurer has identified a question about whether coverage applies, with an [ISSUE] placeholder for the specific point. The insurer says it will go on investigating and defending as appropriate. It also keeps three options open if coverage is determined not to apply: denying coverage, withdrawing from defense, or seeking reimbursement. The template ends with the sentence "This letter is not a denial."